Two of the five plugins in a game studio's repository never appeared for staff in Claude after the last update. Marek, who manages the studio's Claude Enterprise organization, has been comparing folders by hand to guess what went wrong.

He can read the answer on the marketplace's own page. In Team and Enterprise organizations, a marketplace is a source of plugins, such as a synced GitHub or GitLab repository, and each one has a page reached by selecting it under **Marketplaces** in **Organization settings**. When a sync fails, that page states the date and the reason. If plugins were skipped during the sync, it also offers a **View affected items** link. Marek checks the reason, follows the link if it is shown, and after correcting the repository selects **Re-sync** (or **Check for updates**) to try again.